**Q: .NET question. My Claude fallback list has three entries, non-streaming. The first retry failed, but the exception I caught came from the third model. Bug?**

A: That's the intended behavior of `BetaRefusalFallbackHandler`, the C# SDK's client-side refusal fallback (beta). When a non-streaming retry returns an error, the handler runs the next entry, and the error it finally raises is the last entry's.

One extra attempt can appear along the way. After a 400 error, a retry that carried a credit token and whose entry has fields other than `model` is first sent once more without the token. An entry holding only `model` doesn't get that resend.

State in C# is created and applied like this:

```csharp
var state = BetaFallbackState.Create();
using (state.Use())
{
    // beta-namespace Create a Message call
}
```